# Azure AI Foundry for the Claude Office add-in: resource key or Entra sign-in

The `claude-for-msft-365-install` plugin configures the Claude Office add-in to call an organization's own cloud instead of Anthropic's API. Its `/claude-for-msft-365-install:setup` wizard offers two ways to reach Azure AI Foundry. Both start from a Foundry resource with at least one Claude model deployed and from the resource name, which is the subdomain of the endpoint URL: `contoso-foundry` in `https://contoso-foundry.services.ai.azure.com`.

| | Key-based | Keyless |
|---|---|---|
| Credential | The resource key | Each user's own Entra identity |
| Values captured | `azure_resource_name`, `azure_api_key` | `azure_resource_name`, `entra_sso=1`, `graph_client_id`, `entra_scope=https://cognitiveservices.azure.com/.default`, `gateway_auth_source=entra` |
| Azure preparation | Copy **KEY 1** from **Keys and Endpoint** in the Azure Portal | Configure the Entra app with the Azure Cognitive Services `user_impersonation` permission; grant each user the **Cognitive Services User** role on the resource |
| Admin consent | Not needed unless per-user config is also used | Always needed, on the Cognitive Services permission |

The keyless option exists so that the resource key does not have to be distributed. Its `graph_client_id` identifies the organization's own Entra app. No model configuration is needed when capturing the key, because the add-in auto-detects which Claude models the resource has deployed.

The consent row follows the wizard's general rule. Azure admin consent is Step 2 of the wizard, carried out by following `commands/consent.md`, and it is required only when `entra_sso=1` is set. The wizard names Bedrock, where the Entra token serves as the STS web identity, and per-user config through extension attributes or a bootstrap endpoint as cases that need it. Keyless Foundry also sets `entra_sso=1`, while plain key-based Foundry does not.